**Some of my older Managed Agents sessions on Amazon Bedrock have vanished from the list. A teammate says they were archived. I assumed listing returned everything, so how do I see them?**

Listing does not return everything by default. The beta List Sessions endpoint for Amazon Bedrock (`GET /anthropic/v1/sessions`) leaves archived sessions out unless you ask for them, because the `include_archived` query parameter defaults to false. Set it to true to bring them into the results:

```
GET /anthropic/v1/sessions?include_archived=true
```

To tell the two kinds apart in the response, check each session's `archived_at` field. It holds the date-time at which the session was archived, and it is null for a session that has not been archived.